A setup token is one of the tunnel tokens of an MCP tunnel in Claude Enterprise, and whoever holds it can add or revoke a certificate authority (CA) on the tunnel. If the tunnel stack connects to Anthropic through a forward proxy that intercepts TLS, that forward proxy is able to read any setup token.